`IsProcessRunning` is the helper that the Zoom plugin's Windows example uses to detect `zTscoder.exe`, Zoom's MP4 encoder. It needs `<windows.h>` and `<tlhelp32.h>`. The function sets `dwSize` on a `PROCESSENTRY32`, takes a process snapshot, walks it with `Process32First` and `Process32Next` while comparing `szExeFile` to the name, and closes the snapshot handle.

```cpp
#include <windows.h>
#include <tlhelp32.h>

bool IsProcessRunning(const std::wstring& processName) {
    PROCESSENTRY32 entry;
    entry.dwSize = sizeof(entry);
    
    HANDLE snapshot = CreateToolhelp32Snapshot(TH32CS_SNAPPROCESS, 0);
    if (snapshot == INVALID_HANDLE_VALUE) return false;
    
    if (!Process32First(snapshot, &entry)) {
        CloseHandle(snapshot);
        return false;
    }
    
    do {
        if (std::wstring(entry.szExeFile) == processName) {
            CloseHandle(snapshot);
            return true;
        }
    } while (Process32Next(snapshot, &entry));
    
    CloseHandle(snapshot);
    return false;
}
```